**Eight sections behind one prior authorization recommendation**

Eight sections follow the disclaimer in the Markdown report that explains a prior authorization assessment. It begins with an Executive Summary and a Medical Necessity Assessment, moves through a Criterion-by-Criterion Evaluation and Validation Checks, and states the Decision Rationale. Documentation Gaps appear next when there are any, each with its criticality level and its impact, and the report ends with the Audit Trail and Regulatory Compliance. This layout belongs to the audit justification document of Anthropic's Prior Authorization Review skill, kept in the anthropics/healthcare repository.